**Claude Code before v2.1.260: CA configuration only through a proxy**

v2.1.260 marks a change in how Claude Code handles certificates for some AWS requests on Amazon Bedrock. Before that version, the CA certificate configuration applied to model discovery, token counting, the STS and SSO calls that resolve credentials, and the setup wizard's credential verification and model checks only when they passed through a configured proxy. When the connection was direct, those requests trusted nothing but the runtime's default certificate store.